Reason codes in Access Transparency, the Claude Platform feature that logs Anthropic's access to your content on the Compliance API Activity Feed, come from a closed list. The `reason_code` field takes one of these values:

- `safety_review`
- `incident_response`
- `policy_violation_investigation`
- `csae_report`

The first two describe content that was viewed, and the last two describe content that was preserved. Should Anthropic introduce another code, it will update the Access Transparency documentation.